Fallback credit is a refund tied to retrying a refused request on a different model. When Claude Fable 5.2's safety classifiers decline a request, the response has `stop_reason: "refusal"`, and the request can then be sent to another model, a step called fallback. Switching models has a prompt-cache cost, and that cost is what fallback credit gives back.